Back from a week of travel, an in-house counsel finds that a hearing took place while he was away. He wants the record to show the day it happened, and he is unsure how much to write.

The `matter-update` skill in the litigation-legal plugin of anthropics/claude-for-legal addresses both points. The event date defaults to today, but Claude is told to accept an override, for example when capturing an event from last week. He simply gives the hearing's actual date. The summary is a one-paragraph narrative with three parts: what happened, what it means, and any immediate implication. The dated entry is appended to the matter's `history.md`. The log's `last_updated` field in `_log.yaml` is a separate value, which the skill sets to today.